The Fusion connection used by design-space-explore, a skill in the Claude for Manufacturing plugin, is desktop only. It acts on the open document through command-based operations on live geometry. No server-side fetch path exists, which means that if the document is not open on the user's machine, the skill has nothing to act on.